**Getting started with evals on Claude Academy**

A builder on Claude Platform who wants a first look at evals can get one in four lessons and a single quiz. No other course shown on Claude Academy's Claude Platform page has fewer lessons; Claude Platform 101, for comparison, has 13. This compact course carries the name "Introduction to evals" and is grouped with the further-learning material, not the starting courses.